**Business verification in the Cyber Verification Program**

Business verification is the option in Anthropic's Cyber Verification Program (CVP) for someone applying on behalf of a company, nonprofit, university, government team, or other organization. It is chosen in the Verification Portal, where the alternative is verifying as an individual. Two of the three CVP tiers carry an extra condition: an application for Red Team Access or Specialized Access must come from a Claude Console or Claude Enterprise organization.